**Exit 1 from the thinking probe: warning I can ignore, or failure?**

Don't ignore it. `drop_block_probe.py`, which replays captured Claude API conversations to find thinking blocks invalidated by history edits on preserved-thinking models like Claude Opus 5.5, uses three codes:

- 0: no break.
- 1: a conversation was inconclusive.
- 2: at least one conversation broke.

The numbers are not ordered by severity, so reading 1 as a mild version of 2 is a mistake. An inconclusive conversation has not been shown to be clean. In CI, any non-zero exit is the signal.

The companion script `prefix_diff.py`, which compares consecutive requests, gives 1 a different meaning: it exits 1 on any mismatch or chain break.